**Q: My provisioning script might attach the same Claude Tag Bundle to the same Slack channel twice. Will I end up with a duplicate, or an error I need to catch?**

You get the existing attachment back. In the beta Claude Tag API, Attach Bundle is a POST to `/v1/organizations/claude_tag/bundles/{bundle_id}/targets`, and the attachment of a Bundle to a Slack channel or workspace is called a Bundle Target. If the Bundle is already attached to the channel or workspace you name, the call returns the Bundle Target that already exists. That holds for workspaces as well as channels.

Detaching works differently: repeating a Detach Bundle request returns 404.